**"No simulators were found" in the iOS Simulator pane**

The iOS Simulator pane in Claude Code Desktop (public beta, macOS) can report that no simulators were found. The message means that Xcode is present on the Mac but has no iOS simulators to list. In this state the pane displays the setup steps you need to follow, and it checks off each step as that step completes.